**"Claude doesn't respond in channels that include guests" (Claude Tag)**

"Claude doesn't respond in channels that include guests" is the opening of a notice that Claude Tag, the Claude app you mention as `@Claude` in Slack, posts in a channel in place of an answer. It appears when two conditions hold together: the channel includes at least one Slack guest account, and the organization restricts Claude in channels that include guests. That restriction is the default. The rest of the notice names two ways out, removing the guests or having a claude.ai organization owner allow Claude there.